**Task first, inputs next, guidelines last**

A prompt template can tell Claude the job in its opening sentence, fill in the values that vary, and close with numbered requirements. For an athlete's meal plan, the opening and the variable values look like this:

```
Generate a one-day meal plan for an athlete that meets their dietary restrictions.

- Height: {prompt_inputs["height"]}
- Weight: {prompt_inputs["weight"]}
- Goal: {prompt_inputs["goal"]}
- Dietary restrictions: {prompt_inputs["restrictions"]}
```

A numbered list headed `Guidelines:` follows these lines and ends the prompt. This layout is the improved meal planning prompt shown in Claude Academy's Claude with Google Cloud's Vertex AI course.